**Getting approved posts onto the schedule**

Once captions are approved, the social posts in Anthropic's small-business plugin boutique example go into a HubSpot queue marked SCHEDULED. Each queue entry shows a time, a channel and a caption preview; the first is Jun 2, 10:00 AM ET, on Instagram, previewed as "Finally, a dress you can wear…". Claude also creates a campaign for them, giving it a name plus start and end dates. The canva-creator skill's worked example calls this step Stage 4, HubSpot staging.